**Paging through all events of a Managed Agents session**

A session's event history in the beta Claude Managed Agents API can span several responses from `GET /v1/sessions/{session_id}/events`. To read all of it, repeat the request with the `page` query parameter set to the cursor from the previous response, and stop once that cursor is null. The cursor is opaque, so pass it along without interpreting it. It appears in the response body as `next_page`, as in this excerpt:

```json
{
  "next_page": "page_MjAyNS0wNS0xNFQwMDowMDowMFo="
}
```